A developer on a library catalog app defines an operation of her own that pulls up a book record, and she names it `read`. Creating the agent fails with a 400 error.

The name is the cause. In Claude Managed Agents (beta), operations that your application runs on Claude's request are called custom tools, and new custom tool names follow three rules. A name can't start with `mcp__`, it can't start with `ant__`, and it can't match the name of a built-in agent tool. The built-in names are `bash`, `read`, `write`, `edit`, `glob`, `grep`, `web_fetch`, and `web_search`. Breaking any of the three rules gets the request a 400 error.

Her fix is to change the tool's `name` to something outside those rules, such as `catalog_read`, and send the request again.